**Delivering a connector and its skills in one install**

Access to a product and instructions for using it are two separate pieces in Claude. The MCP (Model Context Protocol) server provides the access, and skills teach Claude how to work with that server. A developer who wants users to receive the pair in a single installation bundles them together. The package that holds the server along with its skills is a Claude plugin.